A climbing gym chain wants an Anthropic-hosted agent that proposes route-setting schedules. The TypeScript developer's checklist reads: define the agent once and keep it, begin a run, show progress live, and let a manager approve an action before it happens. She also hasn't confirmed that the company's platform can run any of this.

The surface is Claude Managed Agents (beta), and the `claude-api` skill, bundled with Claude Code, has language-specific docs that line up with her list: creating persistent agents, starting sessions, streaming events, and handling tool confirmations. They exist for TypeScript, Python, C#, Go, Java, PHP, Ruby, and cURL.

The skill also documents deployment constraints, meaning which platforms support Managed Agents. That is worth checking first, because on a platform without support the alternative is the Messages API with tool use. Typing `/claude-api` followed by the question brings the skill in.